Priya is on call for a platform team and sees in her logs that attackers are using a hole in an official Model Context Protocol (MCP) SDK right now. She searches for an emergency hotline, thinking that the usual reporting form is meant only for calmer cases.

The private advisory is the MCP project's emergency security reporting mechanism as well as its routine one. Actively exploited vulnerabilities and severe incidents are reported through a private advisory on the affected repository, at `github.com/modelcontextprotocol/<repo>/security/advisories/new`. What changes in an emergency is the opening: the report should state at its start that the vulnerability is being actively exploited or that an incident is under way. Priya's first line says that exploitation is happening, and the technical details follow. Even under time pressure, she posts nothing in public issues, discussions or pull requests.